A junior faculty member in neurology would rather write her study plan in her own order, as she does with papers. Her mentor insists on a fixed outline, and she asks what she gains from it.

The outline he recommends is the clinical trial protocol template in the clinical-trial-protocol skill of Anthropic's anthropics/healthcare repository, and its preface gives the reasons. According to the preface, using the template helps investigators think through the scientific basis of their assumptions, minimize uncertainty in the interpretation of outcomes, and prevent loss of data.

The preface names one more benefit, which concerns the readers of her protocol: a common protocol structure and organization will facilitate review by oversight entities. To follow that common structure, the template tells her to incorporate all of its sections and keep them in the same order.